**A folder full of files named by ID is unfriendly. In my Java downloader for Claude Managed Agents, why not write each one to `outDir.resolve(entry.filename())` so people can tell them apart?**

Because your code didn't choose that name. The value of `entry.filename()` came from the agent or from whoever uploaded the file, so it shouldn't become a path on your disk. Save under the file ID with `outDir.resolve(entry.id())`, and print the filename beside the ID so people can still match them up:

```java
try (var download = client.files().download(entry.id())) {
    Files.copy(download.body(), outDir.resolve(entry.id()), StandardCopyOption.REPLACE_EXISTING);
}
System.out.println(entry.id() + " " + entry.filename());
```

In this Anthropic Java SDK snippet, `entry` is an item from the session's file listing and `outDir` is your local folder.